**Q: I passed my own config to `build_server` in the commerce-agents merchant MCP server. Now every apply from the Managed Agents merchant agent gets held, even after the operator approves. Why?**

Check whether your config sets `require_host_approval=False`. On the Managed Agents path in anthropics/commerce-agents, the approval surface is the platform's pause on `apply_change`, an `always_ask` tool. For that reason the server's `default_config` sets `require_host_approval=False`. Any config you pass to `build_server` has to set it too, or every apply is held.

The setting does not switch off the server's other checks. Provenance and guardrail checks run on every stage and every apply either way.